**`claude-fable-5-2` and `claude-mythos-5-2` in the Anthropic Java SDK**

`claude-fable-5-2` and `claude-mythos-5-2` are two models that the Anthropic Java SDK added in version 3.7.0, released on 2026-11-09. They shipped together in a release that also added parent organization filtering and grouping to the usage and cost reports, as well as the `user_profile.program_status_updated` webhook event.